**Bedrock guardrails and Mantle can't share a gateway config**

A Claude apps gateway that won't start after a new upstream is added may have hit a conflict with guardrails. Requests sent to Amazon Bedrock's Mantle endpoint get no Bedrock guardrail from the gateway, and startup is refused when a `guardrail` on any `bedrock` upstream coexists with a Mantle upstream. Sending inference to that endpoint also takes Claude Code v2.1.283 or later across all replicas. The upstream in question is the one declared with `provider: mantle`.